**What `/v1/messages/count_tokens` reports for a summarized prompt**

`/v1/messages/count_tokens`, when given a conversation that has already been through threshold compaction (a beta Claude API feature), reports the effective token count. It does so by applying the `compaction` blocks, the earlier summaries, that the prompt already contains. Its role stops at measuring: the endpoint does not trigger a new compaction, even though the request carries the `compact_20260112` edit and the `compact-2026-01-12` beta header.